**Q: No template exists for my inquiry type. How does the `/legal-response` skill have me build one?**

The legal-response skill in Anthropic's Legal Productivity Plugin includes a Template Creation Guide, which directs Claude to help users create a new template in six steps:

1. Define the use case.
2. Identify required elements.
3. Define variables.
4. Draft the template.
5. Define escalation triggers, the situations in which the template should not be used.
6. Add metadata.

The metadata step covers the template name and category, the version number and last reviewed date, the author and approver, and a follow-up actions checklist. Afterward, the skill has Claude present the finished template for review and suggest saving the approved version to local settings for future use.